**Channels and playlists compared in the Zoom Video Management API**

The Zoom Video Management API has channels and playlists, each with a collection path and a path for a single item. The Zoom plugin, a partner-built Claude plugin in Anthropic's knowledge-work-plugins repository, inventories the operations on both. The table gives the method and operation ID for each action.

| Action | Channels | Playlists |
|---|---|---|
| Collection path | `/video_management/channels` | `/video_management/playlists` |
| List (GET) | `listVideoChannels` | `ListPlaylists` |
| Create (POST) | `createChannel` | `createPlaylist` |
| Item path | `/video_management/channels/{channelId}` | `/video_management/playlists/{playlistId}` |
| Read (GET) | `getChannelDetail` | none listed |
| Update (PATCH) | `UpdateVideoChannel` | `UpdatePlaylist` |
| Delete (DELETE) | `DeleteChannel` | `DeletePlaylist` |

At the collection level the two resources match: GET lists and POST creates. The item level shows two differences. A single channel can be read with GET, whereas the inventory lists only PATCH and DELETE for a single playlist. Channels also have an extra path, `/video_management/channels/{channelId}/actions`, where PATCH performs channel actions under the operation ID `channelActions`; the inventory has no such path for playlists.

The two resources meet at `/video_management/channels/{channelId}/playlists`, which manages the playlists of one channel. There, GET lists them (`ListChannelPlaylists`), POST adds them (`AddChannelPlaylists`) and DELETE deletes them (`DeleteChannelPlaylists`). Creating a playlist and adding playlists to a channel are therefore separate POST operations on separate paths, `createPlaylist` and `AddChannelPlaylists`. Deletion splits the same way, into `DeletePlaylist` and `DeleteChannelPlaylists`.